Zoom client versions differ in which Zoom Apps SDK APIs they offer, so an app cannot assume that an API it calls is present. The remedy given in the migration guide of the Zoom plugin's zoom-apps-sdk skill is a runtime test: fetch the list of supported APIs, then look for the API's name in it before calling that API. The list comes from `getSupportedJsApis()`:

```javascript
const { supportedApis } = await zoomSdk.getSupportedJsApis();
supportedApis.includes('authorize');
```